**`event.name` and the common fields of Claude Code log events**

`event.name` is an attribute on the OpenTelemetry log records that Claude Code sends to an organization's collector. It holds the event's name without the `claude_code.` prefix, so a record whose body is `claude_code.hook_registered` has `event.name` equal to `hook_registered`. Every record also carries `session.id` and `process.owner`, plus `enduser.id` unless **End-user attribution** is off. The record's resource has the Claude Code version as `service.version` and the computer's name as `host.name`. The name is included when `OTEL_RESOURCE_INCLUDE_HOST` is `"1"`, and versions before 2.1.336 omit it.